**We installed the GitHub App on github.com and it shows Connected, yet Claude in Slack can't reach repos on our GitHub Enterprise Server. Doesn't the app cover both?**

It doesn't. The github.com GitHub App install leaves out GitHub Enterprise Server (GHE) repositories, so a **Connected** status for your github.com organization tells you nothing about them. When Claude Tag can't reach a GHE repository, confirm that the GHE host is registered instead of checking the github.com installation.

The earlier troubleshooting steps come first as usual: make sure the repository is listed in the channel's **Claude's access** table, and run your test in a new thread with a request that names the repository.